**JPMorganChase, Claude and security: what's the connection to Project Glasswing?**

JPMorganChase's security team used Anthropic's frontier models to find and fix vulnerabilities faster, according to Anthropic's November 9, 2026 article on the firm's Claude Code expansion. Anthropic said it had first described that security work in Project Glasswing. The same article counted cyber defense as one stage in the growth of the firm's use of Claude over the preceding year, alongside software engineering and tools for financial advisors.